Rosa's connector shows freight prices, but the numbers come from a logistics partner whose API she relays with its permission. She wonders whether to mention that arrangement in her marketing text when she submits to the Claude Connectors Directory.

The developer portal at claude.ai/directory/manage asks about it directly in the Data handling step. The step asks which of three cases describes the underlying API:

* it is the submitter's own
* it is proxied from a partner with permission
* it belongs to a third party that the submitter doesn't control

Rosa's case is the second. The same step also asks whether the connector handles personal health data or sponsored content. Her freight connector involves neither, and she answers accordingly before moving on to Test & launch.